**Fields of `files.json`**

`files.json` is the index in a ZIP archive of an Artifact version, downloaded from the Claude Compliance API with `GET /v1/compliance/apps/code/artifacts/{artifact_id}/versions/{version_id}` and `multi_file_format=zip`. It includes these fields:

- `artifact_id`: the Artifact ID, as in the request.
- `version_id`: the version ID, as in the request.
- `title`: the version's title, or the version's ID when no title is kept.
- `created_at`: when the version was published (RFC 3339, UTC), or null when that is not known.
- `files`: the files in the archive.
- `omitted_files`: the version's files left out of it.